**`BetaMCPToolConfigParam` as the map value in `Configs`**

`anthropic.BetaMCPToolConfigParam` holds the setting for one MCP tool in the Anthropic Go SDK. It is the value type of `BetaMCPToolsetParam.Configs`, which is declared as `map[string]anthropic.BetaMCPToolConfigParam`. Each key is the name of a tool on the MCP server. The type belongs to the MCP connector, a beta Claude API feature reached through `client.Beta.Messages.New`. The entry below enables `search_tickets`.

```go
Configs: map[string]anthropic.BetaMCPToolConfigParam{
    "search_tickets": {Enabled: anthropic.Bool(true)},
},
```